For an agent in the Claude Managed Agents beta to make pull requests, its definition has to point at `https://api.githubcopilot.com/mcp/`, the GitHub MCP server. No token goes in the definition. Two arguments do the work: `mcp_servers` lists the server, and `tools` includes an `mcp_toolset` whose `mcp_server_name` matches it. This Python example also includes the agent toolset with web search and web fetch disabled:

```python
agent = client.beta.agents.create(
    name="PR Helper",
    model="claude-opus-5-6",
    system="You prepare pull requests on GitHub.",
    mcp_servers=[
        {"type": "url", "name": "github", "url": "https://api.githubcopilot.com/mcp/"},
    ],
    tools=[
        {"type": "mcp_toolset", "mcp_server_name": "github"},
        {
            "type": "agent_toolset_20260401",
            "configs": [
                {"name": "web_search", "enabled": False},
                {"name": "web_fetch", "enabled": False},
            ],
        },
    ],
)
```